**A teammate's Rust code sets a Managed Agents session budget with `.amount("2500")`. Did they really allow $2,500 for one session?**

They allowed $25.00. A Claude Managed Agents budget amount is a string counted in cents, so `"2500"` with `BetaCurrency::Usd` is twenty-five dollars, and `"500"` would be $5.

```rust
use anthropic::types::beta::{BetaCurrency, BetaMonetaryAmount};

// In cents, so $25.00.
let cap = BetaMonetaryAmount::builder().amount("2500").currency(BetaCurrency::Usd).build();
```

Reading the value as dollars leads to mistakes when writing it too: someone who wants a $25 cap and passes `"25"` gets a cap of 25 cents. In the Rust SDK's beta sessions API, the `cap` value then goes into `.budget(BetaManagedAgentsBudget::limit(cap))` on the `SessionCreateParams`.